**`$.ui.selection()` for Claude Code mods**

`$.ui.selection()` was added in Claude Code 2.1.288 (October 2, 2026) for mods, the plugins that modify deeper Claude Code behavior. It returns the text that the user last selected in fullscreen mode. When the selection lies within one transcript row, it returns that row as well; the row is included only under that condition.

```
$.ui.selection()
```